**Identifying where, when and on what machine a stoppage happened**

To pin down a stoppage, a record needs its plant (`site`), its machine in both normalized and original spelling (`asset_id` and `asset_id_verbatim`), its start (`started_at`), the day it counts toward (`production_day`, decided by the cross-midnight rule), its origin (`source_system` and `source_ref`) and an integer `contract_version`. The start time carries a zone, as in `2026-09-08T09:12:00-04:00`, because naive timestamps are ruled out. All eight are marked Required among the stoppage fields of the downtime record contract in the claude-for-manufacturing plugin.